Keiko has already stopped Claude Code from loading customizations out of home folders and repositories at her agency. Two gaps bother her: staff can install plugins from any catalog they find, and they can pass one in on the command line for a single run.

Her existing lock, the managed setting `strictPluginOnlyCustomization`, has a companion for each gap. Combined with `strictKnownMarketplaces`, it lets her choose which plugin marketplaces users can install from. Adding `disableSideloadFlags` makes Claude Code reject the CLI flags that sideload plugins, agents, and MCP servers for one run. In `managed-settings.json`, the first pairing looks like this:

```json
{
  "strictPluginOnlyCustomization": true,
  "strictKnownMarketplaces": [
    { "source": "github", "repo": "acme-corp/plugins" }
  ]
}
```

She then adds `disableSideloadFlags` to managed settings to cover the command-line route.